**Q: I expected a request in my Claude Message Batch to hit the prompt cache from an earlier call, and it missed. I've been comparing prompts by eye for an hour. Can the API just tell me why?**

It can. On the beta `POST /v1/messages/batches` endpoint, each request's `params` accepts an optional `diagnostics` parameter, of type `BetaDiagnosticsParam` or null, for request-level diagnostics. Supply `previous_message_id` there to identify the prior request that you want to compare against. The response then includes `diagnostics.cache_miss_reason`, which explains any prompt-cache divergence from that prior request. Because the diagnostics work at the request level, add the parameter to each request in the batch whose cache behavior you want explained.